To see current staking positions in TRES Finance, filter the Balance State to "Locked" or "Claimable" in the Asset Balances report. To see each separate reward transaction that was aggregated into a rollup entry, a different report is needed, namely Rollup Breakdown. The split between position balances and reward transactions is how staking questions are handled by tres-report-advisor, a skill in the TRES Finance plugin for Claude Code that recommends reports.